**Printing "showing 20 of how many?"**

Lukas is adding a footer to a list of published pages in his TypeScript Agent SDK app. He has the rows that came back, but using the array's length makes the footer read "20 of 20" even when many more pages exist.

A list result from the `Artifact` tool reports `total`: how many artifacts match the listed scope, counting those beyond `limit`. A second field qualifies it. When `total_at_least` is set, `total` is only a lower bound and further artifacts may exist, so the footer should say "at least".

```typescript
if ("artifacts" in out && out.total !== undefined) {
  const prefix = out.total_at_least ? "at least " : "";
  console.log(`Showing ${out.artifacts.length} of ${prefix}${out.total}`);
}
```

Both `total` and `total_at_least` require Agent SDK v0.3.292 or later, and both are optional in `ArtifactOutput`, which is why Lukas checks `total` before printing it.